At a novelists' retreat, Elena hears the same worries surface over dinner. One writer fears that assisted pages would not really be hers, another fears losing the ability to draft alone, and a third wonders aloud whether his craft has any value left. Elena wants to recommend something that takes these feelings seriously.

The Claude Academy course "AI Fluency for Creative Work" is designed to help creators navigate five named concerns about AI:

- Authenticity anxiety
- Dependence
- Settling for good enough
- Slop fatigue and guilt by association
- "What I do is worthless"

The video in the first lesson names these five patterns. An exercise in that lesson then asks each learner to pick the one that resonates most and to describe the specific experience or fear behind it.